Odd dialogue keeps turning up in a text adventure game whose characters are voiced by Claude. The developer has been copying prompts into a separate log file and matching them to monitoring records by timestamp. She also wants the game's Claude calls handled by a tracing setup of her own choosing.

The Anthropic Python SDK covers both wishes through OpenTelemetry options on the client. In the `open_telemetry` dict, `tracer_provider` tells the client which tracer provider to use, and a `content_mode` of `"content"` makes it record content on its spans, the records of traced calls. Placement matters here: `content_mode` is nested under the `traces` key, while `tracer_provider` sits at the top level of the dict.

```python
from anthropic import Anthropic
from opentelemetry.sdk.trace import TracerProvider
from opentelemetry.sdk.trace.export import ConsoleSpanExporter, SimpleSpanProcessor

provider = TracerProvider()
provider.add_span_processor(SimpleSpanProcessor(ConsoleSpanExporter()))

client = Anthropic(
    open_telemetry={"tracer_provider": provider, "traces": {"content_mode": "content"}}
)
```